**The seven-second settle after a turn during a Claude Code runner drain**

After a turn ends, the session's process still has to tell Anthropic that it ended. During a `--drain-wait-sec` drain, a self-hosted Claude Code runner, the process running cloud sessions on your hosts, keeps that session counted as busy for at most seven seconds by default. The cap is the environment-only variable `SELF_HOSTED_RUNNER_POST_TURN_SETTLE_MS`, given in milliseconds and supported from v2.1.275 in the Team and Enterprise public beta. You can change the cap but not remove the hold, because `0` and unusable values revert to `7000`.